A coding agent built on the Claude API tidies up as it goes. It swaps the tool list depending on the step, sometimes switches models, and rewrites earlier messages to shorten them. Prompt caching is on, yet many calls are slow to start responding.

Each of those habits can restart the prompt cache. A change to the model, to the tools or to a request setting can do it, and so can an edit to anything already sent in the conversation. After a restart the model reprocesses content it could have read from the cache, which lengthens time to first token.

Keeping cache hits takes two rules. Hold the configuration steady through a conversation, with the same model, `tools` and settings. Keep history append-only, meaning new messages are added at the end and earlier ones stay untouched. Edits to `system` or `tools` are best made between conversations.